# Briefing: Questions About the RIA Sign Plugin

**What is it?**
RIA Sign is listed in the Claude marketplace as a plugin for signing documents electronically via WhatsApp. From Claude, a user sends documents for signature and tracks them.

**How does it connect?**
Authentication uses OAuth, an authorization method, with the user's RIA Sign account.

**Does sending contact real people?**
Yes. Sending a document dispatches real WhatsApp messages to the signers.

**Which law do the signatures follow?**
By the listing's account, RIA Sign signatures follow Brazilian law, specifically Lei 14.063/2020 and MP 2.200-2/2001, at either the simple or the advanced level.

**Must the contract already be written?**
No. The plugin can draft one from a description given in plain language. A user who already has contract text can send that instead.

**Can a contract be reused?**
It can be saved as a reusable template with placeholders, which each signer fills in at the time of signing. The tools for managing templates are `save_template`, `edit_template`, `get_template` and `list_templates`.

**What else can be managed?**
Five tools deal with envelopes, which are signature requests that have been sent: `get_envelope`, `list_envelopes`, `cancel_envelope`, `send_reminder` and `download_signed_pdf`. Three more concern the account: `list_contacts`, `get_usage` and `upgrade_plan`.